A new associate drafts the closing list of unknowns for an acquisition target and writes, "What is the long-term market opportunity?" Her manager strikes it out, and she wants to understand why. The Corp Dev (Corporate Development) template in the S&P Global plugin's tear-sheet skill takes the manager's side.

In the open questions bullet of its Integration Considerations section, the template names two bad examples: "How defensible is X?" and "What is the long-term market opportunity?" It rejects open-ended strategic questions like these because they are analyst questions, not diligence items. A diligence item is something concrete and actionable that the team must check before making a bid. The associate can fix her list by replacing the market question with an item such as customer contract transferability or outstanding litigation.